The Microsoft 365 connector is connected from Claude's Connectors directory at claude.ai/customize/connectors. Find Microsoft 365 there and select it to open its page, then select the button that connects the account, such as **Connect** or **Add**. If asked which account to connect, choose **Personal account** or **Work or school account** to match, and sign in to Microsoft when prompted. After sign-in finishes, Microsoft 365 is in the list of your connectors at claude.ai/customize/connectors/yours and shows no **Connect** button.